**`served_version_id` settles the outcome after a `5xx`**

`served_version_id` on the plugin object is what to consult when `POST /v1/organizations/plugins/{plugin_id}` (Claude Enterprise Plugins API) ends in a `5xx`. The error leaves the result unknown, because the served version might have changed anyway. Repeating the request is safe, so retry with backoff up to a limit you set. Before giving up, fetch the plugin, here in Python:

```python
import anthropic

client = anthropic.Anthropic()
plugin = client.organization.plugins.retrieve("plugin_01Hq3vX8kZcN2mB7pR4tY9wL")
print(f"served_version_id: {plugin.served_version_id}")
```